**Q: I own an organization in Claude for Government and can see our spending limits on the Billing page, but I can't edit them. As the owner, shouldn't I be able to?**

What you're seeing is the intended behavior. Those limits are spend caps, which restrict how much your organization can spend from its billing account in a 5-hour or 7-day window. In Claude for Government, tenant administrators set them. Organization owners can view their own caps on their organization's Billing page but cannot change them.

To get a cap adjusted, ask a tenant administrator, who edits it on the tenant-level Billing page. Changes take effect immediately, so once the administrator raises or clears the cap that was blocking you, your organization's next request is admitted.